**Q: What happens to a security alert at Anthropic before a person looks at it?**

It goes through CLUE Triage, part of Anthropic's CLUE (Claude Looks Up Evidence) detection and response platform. CLUE Triage performs the first-pass triage before a human analyst ever sees the alert. Claude uses tools to enrich each alert with additional context from across Anthropic's systems, including Slack messages, internal documentation, code repositories and data warehouses. It then assigns a disposition, meaning a verdict on what the alert represents: false positive, true positive, malicious, or expected behavior. Each alert also receives a confidence score, so analysts know where to focus their attention.